The `+` separator joins a modifier to a key in Claude Code's keybindings file, `~/.claude/keybindings.json`. A keystroke can carry one modifier or several, each followed by its own `+`, with the key written last.

```text
ctrl+k          Ctrl + K
shift+tab       Shift + Tab
meta+p          Option + P on macOS, Alt + P elsewhere
ctrl+shift+c    Multiple modifiers
```

The physical key behind `meta` depends on the platform, so `meta+p` means Option+P on a Mac and Alt+P on other systems.